**How does Claude count the size of an image I send through the API? Is it by file size in kilobytes?**

Claude measures an image in visual tokens, and the count comes from the pixel dimensions. Each 28×28-pixel patch costs one visual token. To get the total, divide the width and the height by 28, round each result up, and multiply them. The Claude Cookbook's zoom tool for reading fine image detail computes it with this Python function:

```python
import math

def count_image_tokens(width: int, height: int) -> int:
    """Visual tokens consumed by an image: one token per 28x28 pixel patch."""
    return math.ceil(width / 28) * math.ceil(height / 28)
```

A 1325×777 chart covers 48 patches across and 28 down, which is 1344 visual tokens. Because both divisions round up, a partial patch at an edge counts as a whole token.